**Worked example: a new developer joins a team that uses Claude Code**

Suppose a developer joins an organization that has followed Anthropic's guide "Scaling agentic coding across your organization." Her first days show several of the guide's recommendations at work.

She begins by cloning the project's repository. Her team has placed a file named CLAUDE.md, which Claude automatically pulls into context when a new conversation starts, in the repository root, checked it into git and committed it to the main branch. As the guide describes, she automatically inherits the project's Claude Code configuration and context, the same content her teammates share across their sessions.

Her onboarding checklist includes reviewing and understanding that CLAUDE.md file. Anthropic recommends this step so that new team members understand how Claude Code should be used within the project as well as the codebase itself.

Next she moves to a release branch and finds that its CLAUDE.md content differs from what she saw on a feature branch. Development patterns differ significantly between the two in this project, which is the condition under which the guide suggests considering branch-specific CLAUDE.md content that reflects the current development focus.

Later she attends an agentic coding workshop that the organization runs itself, led by an early adopter. This matches the last step of the guide's strategy: as adoption grows, the pilot users who first tried the tool evolve into internal consultants, and eventually early adopters lead sessions and create ongoing educational content inspired by their own learnings.